**Claude Code v2.1.200 and the killed-install message**

v2.1.200 is the dividing line for how the Claude Code install script on macOS and Linux reports a terminated install. Before that version, when the `claude install` step was terminated, the script exited and left only the shell's bare `Killed` line on screen. It did not print `Installation was killed before it could finish`, the message that now reports the termination along with its exit code.